Focus view was added to Claude Code in version 2.1.97 on April 8, 2026, as a toggle on `Ctrl+O` in `NO_FLICKER` mode. The view showed three things: the prompt, a one-line tool summary with edit diffstats (short statistics on what the edits changed), and the final response.